Devices that already carry an MDM (mobile device management) profile for Claude Desktop need a review before the first user signs in to an organization that uses the Enterprise Admin Console for Claude Desktop 3P. The check is whether the profile is limited to what the deployment expects, which is app-behavior keys plus one named key, `forceLoginOrgUUID`.